Olu uses Git Bash and has a welcome banner in his `~/.bashrc`. His teammate's guard script for Claude Code works on her machine but does nothing on his. He ruled out the banner early, reasoning that background scripts never load his profile.

That reasoning is wrong for his setup. The script is a Claude Code hook, a shell command run at a specific lifecycle point. Hooks do run in non-interactive shells, but Git Bash still sources the profile, and so do some configurations, such as `BASH_ENV` pointing at `~/.bashrc`. Anything the profile prints reaches stdout ahead of the hook's JSON.

The order matters because, unless the hook is async, Claude Code treats output that doesn't start with `{` as plain text and ignores the JSON. Olu can keep his banner by wrapping its `echo` statements so that they run only in interactive shells.